When an instruction file grows long, it consumes more context and Claude's adherence to what it says goes down. For that reason, Claude Code users are advised to keep each file of persistent instructions below 200 lines. The file in question is CLAUDE.md, which Claude reads when a session starts. A team whose project CLAUDE.md has swollen past that length can expect weaker instruction-following than a shorter file would get.